When the `data-consolidate` skill in Claude for Manufacturing runs with connectors only and no export files, five tabs of its dataset workbook cannot be built: production output, downtime, inspection, plan and lots. The lots tab is on the list because lot numbers come only from the MES (manufacturing execution system) or quality exports. The skill tells Claude to name each of these tabs as missing, not empty. Its reasoning is that an absent tab is a named gap, while an empty tab reads as "nothing happened."